After one model refuses a request on Claude Platform, a different model can pick that request up, sometimes only with changes to its parameters. In this Python SDK client, a refused fast mode request to `claude-opus-5-5` moves to Claude Opus 4.8, and `"speed": None` strips `speed` so that the retry runs at standard speed. The model that steps in, here `claude-opus-4-8`, is called the fallback model.

```python
from anthropic import Anthropic, BetaRefusalFallbackMiddleware

client = Anthropic(
    middleware=[
        # None removes speed from the retry
        BetaRefusalFallbackMiddleware([{"model": "claude-opus-4-8", "speed": None}]),
    ],
)

response = client.beta.messages.create(
    model="claude-opus-5-5",
    max_tokens=1024,
    speed="fast",
    messages=[{"role": "user", "content": "How do I prevent buffer overflows in C?"}],
)
print("Served by", response.model)
```